**Q: Experienced admin here. Deleting a SCIM directory sounds like a quick way to deprovision the whole company. How do I drop the old one safely when changing IdPs for Claude?**

Sequence is what makes it safe. First set the provisioning mode of your Claude or Claude Console organization to "Invite only", on all connected organizations. Then click "Manage SCIM" > "Delete Directory".

In invite only mode, deleting the directory does not trigger directory sync events, and that includes user deprovisioning, so your users stay in the organization. The mode change itself should come approximately one hour after you disable SCIM pushes (Create/Update events) on the current identity provider (IdP). This step applies only if the organization has a SCIM directory; after it, you move on to deleting the single sign-on connection.